`ComputerLeftMouseDownConfig`, `ComputerLeftMouseUpConfig`, `ComputerMiddleClickConfig`, `ComputerMouseMoveConfig` and `ComputerRightClickConfig` are objects defined by the Claude Messages API. Each one holds the config overrides for a single mouse tool in the `computer` toolset. The object names follow the tool names, so `ComputerMouseMoveConfig` belongs to `mouse_move` and `ComputerRightClickConfig` belongs to `right_click`.

```
ComputerLeftMouseDownConfig  left_mouse_down
ComputerLeftMouseUpConfig    left_mouse_up
ComputerMiddleClickConfig    middle_click
ComputerMouseMoveConfig      mouse_move
ComputerRightClickConfig     right_click
```